An internal meeting-notes assistant at a manufacturing firm runs on Microsoft Foundry. The developer adding Claude Sonnet 5.6 intends to click through the deployment screens, accept whatever is preselected, and assume that every feature the assistant uses will be there.

The deployment contains a choice worth making deliberately. On Microsoft Foundry, Claude Sonnet 5.6 should be deployed with **Custom settings**, and the developer chooses its hosting option. That option determines where prompts are processed.

The default hosting option is **Hosted on Azure**, and it has two limits. Some features aren't supported under it, and not every Azure subscription has it available. The developer therefore compares the features that the assistant uses against what **Hosted on Azure** supports, and confirms that the firm's subscription offers it, before settling on the default. The model ID for Claude Sonnet 5.6 on Microsoft Foundry is `claude-sonnet-5-6`.